Before writing any integration code, a systems administrator at a regional newspaper wants a quick look from her terminal at who holds access to the newsroom's Claude project.

One curl command against the Claude Compliance API does it. The List project collaborators endpoint returns the users, groups and organization-wide grants on a project:

```bash
curl https://api.anthropic.com/v1/compliance/apps/projects/$PROJECT_ID/collaborators \
    -H 'anthropic-version: 2026-10-21' \
    -H "Authorization: Bearer $ANTHROPIC_COMPLIANCE_API_KEY"
```

She sets two shell variables first. `PROJECT_ID` holds the project ID as the list endpoint returns it, in a form like `claude_proj_abc123`, and `ANTHROPIC_COMPLIANCE_API_KEY` holds the key sent as a bearer token. The `Authorization` header is in double quotes so that the shell expands the variable. The call is a GET request with no body. Because it sets no `limit`, it returns at most 20 entries, the default.